**Error codes when deleting a Message Batch**

*What failures should I handle for batch deletion in the Claude API, and where in the response do I find the code?*

The Delete a Message Batch endpoint, `DELETE /v1/messages/batches/{message_batch_id}`, has two specific error codes:

- `claude_code_key_creator_not_member`, with HTTP status 400
- `organization_on_hold`, with HTTP status 400

Each one appears in the response body as the value of `error.details.error_code`. Because both share status 400, the status alone won't tell them apart, so read that field to distinguish them. These two are not the complete set of failures: like any method in the Claude API, this endpoint can also return the general HTTP errors, and your handler should cover those as well.